A developer building a grant-proposal drafting tool finds that very long drafts get cut off before the final section. Her background worker makes plain, non-streaming calls, and she assumes that any way of picking up a cut-off reply would force her to rewrite the worker around streaming.

Resumable Messages on the Claude API fits her case without that rewrite. With the feature enabled, a response can pause and return a token that lets the application resume the turn. Pausing works for streamed and non-streamed requests alike, so her worker can keep its current style. The feature is in beta and uses the beta header `resumption-2026-10-08`. In a paused response, she finds the token in `stop_details.resumption`, which looks like `{"type": "available", "token": "..."}`.